Most bugs in a restaurant reservation agent come from bookkeeping: a failure not flagged, a result attached to the wrong request, a turn missing from the history. The developer would rather write only the reservation rules.

The tool runner, a beta feature of the Claude SDKs reached in Python through `client.beta.messages.tool_runner()`, takes on that bookkeeping. It wraps errors, formats results, and manages the conversation internally. A tool can therefore signal trouble by raising, with no surrounding `try`/`except` and no hand-built `tool_result` block (the block that carries a tool's outcome back to Claude). With the Anthropic Python SDK:

```python
import json
from anthropic import beta_tool

@beta_tool
def book_table(party_size: int) -> str:
    """Book a table.

    Args:
        party_size: Number of guests.
    """
    if party_size > 8:
        raise ValueError("Party too large (max 8)")
    return json.dumps({"status": "booked"})
```

Pass `book_table` in the runner's `tools` list.